# Reference: the post-drill summary template in `cold-call-prep`

The `cold-call-prep` skill in the Law Student plugin of Anthropic's claude-for-legal repository drills a student on questions a professor may ask about an assigned case. Step 4 closes the session with this markdown summary:

```markdown
# Cold-Call Prep — [case] — [date]

**Questions drilled:** [N]
**Strong:** [questions where they were confident + right]
**Shaky:** [questions where they guessed or hedged]
**Missed:** [questions where they didn't know]

## Before class tomorrow:
- [specific thing to re-check — facts they got wrong, rule they couldn't state]
- [if shaky on policy/theory: "read the dissent again — that's usually where policy questions come from"]

## Questions likely to come up in class:
- [top 3 of the 10 — the ones the professor is most likely to lead with]
```

**Heading and tally.** The title carries the case and the date. Below it come the count of questions drilled and three groups. Strong requires both confidence and a right answer, Shaky covers guesses and hedges, and Missed covers what the student didn't know.

**Before class tomorrow.** This part names specific items to re-check, such as a fact the student got wrong or a rule they couldn't state. Its second line is conditional: a student shaky on policy or theory is pointed back to the dissent, which the skill says is usually where policy questions come from.

**Questions likely to come up in class.** This part lists the top 3 questions the professor is most likely to lead with.

One limit applies to the skill's predictions. It does not forecast jurisdiction-specific niche questions. A professor's known hobby horses can be recorded in the class notes in `~/.claude/plugins/config/claude-for-legal/law-student/CLAUDE.md`, and the skill can then weight its questions accordingly. Without such notes, it works from general patterns.